**Can I keep my Messages API request format if I call Claude through Amazon Bedrock?**

*We already have code built around the Claude API's Messages format. Do we have to rewrite every request body to go through AWS?*

You can keep the shape you know. Claude in Amazon Bedrock exposes Claude through the Messages API on Bedrock's `bedrock-mantle` endpoint, at this path:

```
/anthropic/v1/messages
```

The Messages API shape there is the one you use with the Claude API. What comes from AWS is the layer around the call: authentication, billing, and security boundaries are all AWS-native. In practice, you authenticate with a Bedrock service role, an IAM assumed role, or a Bedrock bearer token, and you send Messages API requests to `bedrock-mantle`.